A doctoral student in plant genetics has read about a large collection of scientific tools built for language models, and she wonders how an AI assistant such as Claude would actually reach them. She asks a labmate what connects the two.

The connection is the Model Context Protocol (MCP). The collection she read about is ToolUniverse, an ecosystem for creating AI scientist systems from any large language model, which its Claude marketplace listing credits with more than 600 machine learning models, datasets, APIs and scientific packages. The marketplace offers ToolUniverse as a bundle, and that bundle exposes ToolUniverse capability via MCP. The listing states that this enables AI assistants to perform complex scientific tasks. For the student, the practical step is on the ToolUniverse plugin page in the Claude marketplace, where she chooses "Add to Claude."